An ID like "clid_01HXZ4..." in a Claude Compliance API `platform_federated_authentication` activity tells a reviewer which OAuth app the caller asked to authenticate as. If the caller was doing something else, such as a federated workload exchanging an OIDC token for Anthropic API credentials without acting as an OAuth app, no such ID is included. The optional field that holds it is `oauth_app_id`, nested in the activity's `event_data` object.